# Worked example: from a Chrome dashboard to the desktop with Claude Cowork

Priya has a Pro plan, so her new Claude Cowork tasks run in the cloud and are stored with her Claude account. She is looking at a sales dashboard in Chrome and wants a summary built from it.

**Starting in the side panel.** She clicks the Claude icon in the Chrome toolbar. The Claude in Chrome side panel begins a Cowork session immediately, with no chat or Cowork selector. Claude can read the tab she has open, and the Claude Desktop app is not required for that. Had she asked Claude to drive the browser itself as part of the task, the desktop app would have needed to be open.

**Answering a question.** Priya heads to a meeting. Claude needs to know which quarter to cover, so her phone shows a notification, which happens whenever Claude needs input. She opens the same session in the mobile app, checks progress, answers, and redirects Claude toward one region.

**Finishing on desktop.** Another phone notification tells her the task is finished. Back at her desk, she picks up the session in Claude Desktop and works with the downloaded files there.

The sequence is the general one for moving between surfaces: begin on any surface, reopen the session on another to review, reply or redirect, and retrieve the finished output wherever you happen to be. On an Enterprise plan, the side panel step works only after an owner enables Claude in Chrome and Cowork in the cloud, and mobile access also needs an owner to enable it.